**Design note: two recovery paths for bad tool input on Claude API streams**

**Context.** Our TypeScript service streams Claude API requests whose user-defined tools set `eager_input_streaming: true`, so tool input arrives unbuffered and can be malformed. Recovery turns on one question: do we hold the `tool_use` block, and with it an ID to reply to?

**Path 1: the block is in hand.** This is the case in a manual loop after `finalMessage()` (`get_final_message()` in Python) and in a raw SSE client. If validation fails, the tool stays unexecuted and the received text goes back to Claude as an error result so that it can retry:

```json
{
  "type": "tool_result",
  "tool_use_id": "toolu_01...",
  "is_error": true,
  "content": "{\"INVALID_JSON\": \"<the unparseable input you received>\"}"
}
```

A JSON library produces the `content` wrapper. Concatenating strings would leave quotes from the bad input unescaped.

**Path 2: the SDK raised first.** Either tool runner (beta, Python or TypeScript) and the Python stream can throw a parse error before the block completes. No `tool_use_id` exists at that point, so an error result is impossible and the request is re-issued.

**Where the handler sits.** The TypeScript SDK turns the fragments into tool input at the `content_block_stop` event. A parse failure rejects the await in progress: `for await (const event of stream)` when events are iterated, and `await stream.finalMessage()` when they are not. One handler therefore spans both iteration and the final read.

**What the handler accepts.** It takes the JSON parse error and nothing else. Typed API errors, `AuthenticationError` and `RateLimitError` among them, are rethrown so that an auth or rate-limit failure is never recorded as bad JSON. Retries have a fixed cap.